**Q: I've got years of production CAD models. What about them is most likely to trip up automated variant generation with design-space-explore?**

The `design-space-explore` skill in the Claude for Manufacturing plugin names a base model that isn't properly parametric as its most likely real-world blocker. A parametric model is built from driving dimensions: change `wall_thickness` and the geometry regenerates. The skill says many real production models are not built that way, and it tells Claude to detect and report the problem before anything is generated. A second risk is a model with external references or in-context relationships. Variant generation can break them, so the skill has Claude detect them and warn the engineer before generating.